**If AI is this capable, wouldn't the best results come from letting it run the whole task without me?**

No. According to Claude Academy's AI Fluency for K-12 Educators course, the most effective applications of generative AI combine human strengths with AI strengths. The AI contributes things like versatility across tasks and the ability to discuss almost any topic. People contribute what AI can't: critical thinking, judgment, creativity and ethical oversight. That human role matters because generative AI can hallucinate, can hold outdated information, and can sound confident when it is wrong. A teacher working with Claude gets better outcomes by deciding which tasks to hand off and which results to verify personally.